**Q: Did Claude get some way to move files in and out of connected apps? I thought I saw a release note about it.**

Yes. Claude's changelog entry titled "Transfer files with connectors" announced that file transfers with connectors are generally available. The feature works in two directions. A user can ask Claude to send their files to a supported connected app, and a user can ask Claude to save files from those apps. Connectors are the links between Claude and outside apps, and only supported ones take part: the feature applies to directory connectors whose developers have added file support. Availability also depends on the plan and on where Claude is being used, so the general availability label does not mean that every account has it switched on.